**Q: I'm new to this and a bit nervous about breaking something. How do I tell which tools in the Subtotal plugin for Claude can alter our account?**

Subtotal: For Brands marks them for you, using two labels. A tool that changes your account is marked as a write action. A tool that removes or overwrites something is marked as destructive. The labels are useful because the plugin does more than answer questions: it can enable or disable retailers, manage product groups, Link tokens, webhooks, flows and team invites, and disconnect a connection. Asking questions about purchase data is a different matter, since the plugin's listing states that queries are read-only.